A new Claude Code cloud session may not use the compaction behavior you chose earlier for your native 1M models. The fix is to save or clear the auto-compact window for cloud sessions, using `/autocompact` with a size to save and `/autocompact auto` to clear. For people signed in through a claude.ai subscription, cloud sessions can inherit that earlier choice, namely the **Apply** or **Keep** response to the "Autocompact now defaults to 400k tokens" prompt.